**Q: I'm new to containers. If I run my Agent SDK agent in one, what is actually separated from my machine and what isn't?**

Containers get their isolation from Linux namespaces. A container running Claude Code or an Agent SDK application sees a filesystem, a process tree, and a network stack of its own, distinct from what other containers see. The kernel is the part that isn't separated: every container shares it with the host. How strong the isolation ends up being depends on how you set the container up.